A developer on an online marketplace's infrastructure team wants her own code to answer two questions about the company's record of access events on Claude Platform. Is this event really in the record? Does today's record still contain everything that last month's did? She needs to know which hashing scheme to implement.

The Access Transparency transparency log uses the algorithms in RFC 9162 (https://www.rfc-editor.org/rfc/rfc9162) for its Merkle tree, inclusion proofs, and consistency proofs. The log is in beta, and customers eligible for Access Transparency read it through the Compliance API.

The Merkle tree hash lets a signed checkpoint commit to every entry so far. An inclusion proof answers her first question: it must reproduce the signed root hash for the event. A consistency proof answers the second: it must lead from her archived checkpoint's tree size to the checkpoint now served. She implements both by following RFC 9162, or computes them from hash tiles.